# Shared or Separate? Internal Use and Customer Use of EFS Compared

A company that offers Enterprise Frontier Safeguards (EFS) to customers on Claude Platform has two kinds of Claude traffic to account for: what it sends for its customers and what it uses internally. The setup treats them jointly in one respect and apart in another.

| Aspect | Shared or separate | Detail |
| --- | --- | --- |
| Terms | Shared | The current terms on the Verification Portal's **Enterprise Frontier Safeguards** card apply to the company's use of EFS and to its customers' use. |
| Organization | Separate | Each kind of traffic needs its own organization; distinct workspaces inside one organization fall short. |

The shared terms live on that one card only. A different terms card in the portal represents a different set of terms.

Customer use has to be established before the terms are accepted. The sign to look for is a mention of customers on the EFS card under **Programs**. Absent that mention, the admin picks **Customer use** when the portal asks. The company has no way to switch back on its own afterward. If the portal doesn't present the choice at all, setup pauses there while the admin asks the Anthropic account team.

The internal side is handled through the card's setup steps, which can either create an internal organization or link one that exists. An admin linking one should check the selection closely, because the link can't be undone.

Both of these decisions belong to a set of three in the portal (portal.anthropic.com) that are hard or impossible to reverse. The third is the confirmation that an organization doesn't process protected health information (PHI).